**The pinned name at `tool.register`**

At the `tool.register` event, Claude Code's engine pins the tool's name. A hook beneath that hands on another name fails, and the chain goes on without it. This matters to the sec-default mod, which from the outermost seat decides whether a person's plugin may register a tool: the name it judges is the name registered. A tool that was registered earlier is judged again at `tool.list`, the event whose answer is the session's tool pool.